An administrator at an architecture practice marked `~/Work/%X%/a` as read-only for Claude. On computers where the variable `X` was never set, designers report that all of `~/Work` has become read-only.

Claude Desktop v3.6556.1 (2026-10-22) introduced this behavior for `allowedWorkspaceFolders`, the list of folders Claude is allowed to work in. When a read-only entry contains a `%VAR%` that is unset or unsupported, the folder holding the variable turns read-only, which here means `~/Work`. On SSH hosts, any `%VAR%` counts. If the variable starts the entry, every allowed folder turns read-only.

One case did not change: another system's variable, such as `%APPDATA%` on macOS or SSH, is still ignored. The administrator can fix the designers' machines by replacing `%X%` with the actual folder name.